**Which ids the generated file metadata endpoint accepts**

Any value that the Claude Compliance API's chat messages endpoint (`GET /v1/compliance/apps/chats/{claude_chat_id}/messages`) lists at `chat_messages[].generated_files[].id` works when asking for that file's metadata. A client can pass the value along as it was returned, handling it as an opaque string rather than reading meaning into its format. The parameter that receives it is `claude_gen_file_id`, in `GET /v1/compliance/apps/chats/generated-files/{claude_gen_file_id}`, the lookup for files that the assistant made through tool use.